**Q: Am I right that Reversia doesn't charge extra when I add more languages to my Shopify store?**

Yes, you are. Anthropic's case study on Reversia, the Paris-based Shopify translation platform built on Claude, says it supports 110+ languages with no per-language surcharge. That count includes regional variants. The same case study reports that more than 100 brands use Reversia. On pricing more broadly, the company charges a flat monthly subscription rather than per-word rates. Co-founder Anatole Rozan noted that most of the translation apps he found on Shopify capped the number of languages a merchant could add.